Tomás manages a backend for an events company. He wants one set of Zoom credentials to serve both his user lookups and his meeting routes, and he wants nothing left in the cache when a container stops. The Zoom plugin's Server-to-Server (S2S) OAuth with Redis example, in anthropics/knowledge-work-plugins, names both among its benefits.

First, a single token serves all requests and gives account-wide access; the example applies the same `tokenCheck` middleware to `/api/users` and `/api/meetings`. Second, a graceful shutdown clears the cached token on exit:

```javascript
const cleanup = async () => {
  console.log('Shutting down gracefully...');
  await redis.del('access_token'); // Clear cached token
  server.close(() => {
    redis.quit(() => process.exit());
  });
};

process.on('SIGTERM', cleanup);
process.on('SIGINT', cleanup);
```

When the process receives SIGTERM or SIGINT, it deletes the `access_token` key, closes the server and quits Redis.